**Q: Reviewing a config where every single entry in `tools` has `defer_loading: true`, including the search entry. Is that valid?**

It isn't. A Claude API request that uses the tool search tool has to leave at least one tool non-deferred, meaning without `defer_loading: true`. Normally that tool is the tool search tool itself, which should never carry the flag. Remove it from the search entry so the entry looks like this:

```json
{
  "type": "tool_search_tool_bm25_20251119",
  "name": "tool_search_tool_bm25"
}
```

On the Claude 4.5 and later models that support tool search, Claude's starting context then holds the tool search tool plus any other tools you left non-deferred. Everything marked as deferred waits until Claude finds it through a search.